To see which headers a currency-conversion agent really sends, a developer wants to point it at a public test site that repeats each request back. The rates key is stored in a Claude Managed Agents vault as an `environment_variable` credential, and the test site would be added to its allowed hosts.

That step would expose the key. Inside the sandbox, the variable holds only an opaque placeholder. The real secret is swapped in at egress, meaning after the request leaves the sandbox, and only on requests to the credential's allowed hosts. Once the test site is allowed, it receives the true value. Responses return to the sandbox unredacted, so the echoed headers would put the key where the agent's code can read it.

Keep the allowed hosts to services that you trust, here the rates provider, and leave header-echoing endpoints off the list.